**Answering in your own words when no option fits**

When none of the offered choices matches what you want to say, start typing on any of them and your text becomes the answer. Pressing Esc transfers that text to the prompt instead. In the terminal, the "Chat about this" row and the option previews were taken away. All of this describes Claude's questions in Claude Code as changed by release 2.1.339 on December 7, 2026.